# Worked example: a streamed draft that changes authors

A writing assistant streams drafts from `claude-sonnet-5-5` on the Claude API. It uses server-side fallback, the beta feature that retries a request on another model after a safety-classifier refusal. The request is sent with the `server-side-fallback-2026-07-01` beta and includes these fields:

```json
{
  "model": "claude-sonnet-5-5",
  "max_tokens": 1000,
  "fallbacks": "default"
}
```

**First attempt.** Claude Sonnet 5.5 starts the draft, and the editor pane renders the words as they stream. Suppose a classifier refuses after a few paragraphs.

**Handover.** The refusal's category selects a fallback model, which takes over partway through the stream. The assistant doesn't need to stop rendering. It inserts a divider at the point where the model changed and continues with the new text below it. The fallback attempt starts from the original request, with `messages` and `system` carried over unchanged.

**Attribution.** The user asked for Claude Sonnet 5.5, yet a different model finished the job. A streaming application can find out which model answered, so the assistant stores that model with the draft instead of assuming it was the requested one.

**Accounting.** This request had two attempts, meaning two runs on two models. Billing for server-side fallback is defined for each attempt, and the response reports it, so the assistant's cost log takes its figures from the response. The log also can't treat 1000 as a ceiling on streamed output, since `max_tokens` limits each attempt's own output and the stream's total can exceed it.

**If the second model declines.** Default routing is one level deep, so that refusal is the response and the assistant shows it.